**For Zoom Events attendee actions, I believe event-level and session-level calls use separate scopes. Can you confirm?**

They do. The granular OAuth scopes reference in the Zoom plugin for Claude (anthropics/knowledge-work-plugins) lists four scopes in the Zoom Events Attendee Actions group. For an event, listing attendee actions uses `zoom_events:read:list_attendee_actions` and updating them uses `zoom_events:update:batch_attendee_actions`. For a session, listing attendee actions uses `zoom_events:read:list_session_attendee_actions` and updating them uses `zoom_events:update:batch_session_attendee_actions`. Both update scopes carry `batch_` in their names. All four also have an `:admin` variant, such as `zoom_events:update:batch_session_attendee_actions:admin`.